**`max_list_cost` with amount `"500"` in a Python update**

`max_list_cost` set to `{"amount": "500", "currency": "USD"}` gives a budgeted Claude Managed Agents (beta) session a $5 cap. The Python SDK sends it through `client.beta.sessions.update`:

```python
updated_session = client.beta.sessions.update(
    session.id,
    budget={
        "type": "limit",
        "max_list_cost": {"amount": "500", "currency": "USD"},
    },
)
print(updated_session.budget.max_list_cost.amount)  # 500
```

The amount is a string of whole US cents, which is why the printed value is `500`. The session must already have a budget, and $5 must be strictly more than its consumed list cost.